**I'm about to open my first matter with the employment-legal plugin. What will it ask me, so I can have things ready?**

`/employment-legal:matter-workspace new <slug>`, in the employment-legal plugin of Anthropic's claude-for-legal repository, runs a short intake interview covering seven items:

1. **Client:** the party you represent, or the internal business unit if you are in-house.
2. **Counterparty:** the other side, which may be multiple parties.
3. **Matter type.**
4. **Confidentiality level.**
5. **Key facts:** 2–5 sentences on what the matter is about, who the stakeholders are and what is at stake.
6. **Matter-specific overrides to the practice playbook**, such as "counterparty is a strategic partner — relationship-preserving tone".
7. **Related matters:** the slugs of any connected matters.

A slug is a matter's short lowercase, hyphenated identifier, and you supply one for the new matter in the command itself.